A knowledge manager at a consulting firm wants to know how many of the skills shared company-wide this quarter were looked at by a person, so that she can plan reviewer workload. Checking the organization's Publishing setting gives her one value for everything, not an answer for each item.

The Compliance API activity feed gives the answer per submission. In `GET /v1/compliance/activities`, the `publish_policy` field of an `org_library_submission_resolved` activity describes how that submission to the organization library was resolved, whatever the organization's setting. It is "review" when a library reviewer accepted or denied the submission, and "open" when it was accepted on submission with no reviewer. The field is optional and nullable, and its enum also lists "off" and "unspecified". The same field name on `org_library_submission_created` means something different: the organization's Publishing setting when the submission was made.